# Decision guide: what will `user.interrupt` do to this thread?

In Claude Managed Agents (beta), each agent of a multiagent session works in a session thread, and the `user.interrupt` event stops work. Its effect depends on scope and on the target's state.

**First choose the scope.** To stop one thread, name it in `session_thread_id`. In the Python SDK:

```python
client.beta.sessions.events.send(
    session.id,
    events=[{"type": "user.interrupt", "session_thread_id": thread.id}],
)
```

To interrupt the whole session, drop that field. The interrupt then reaches all threads that aren't archived, the primary thread among them.

**Then check the named thread.**

| Target | Result |
| --- | --- |
| Subagent thread blocked on `requires_action` | Every pending tool call is closed with an error tool result |
| Child thread idle with `end_turn` or `budget_reached` | No-op |
| Terminated thread | 400 error |
| Thread of a workflow run | Nothing stops |

In the first case, the error result reads "Tool execution was interrupted before completion. Please retry." The platform then emits `session.thread_status_idle` again, this time with `stop_reason: end_turn`. It does so directly, with no sampling of the model.

**Finally, consider dynamic workflows.** In a session that uses them, `user.interrupt` is the wrong tool for ending a workflow run, because no interrupt ends one. An interrupt does close the pending tool calls of other child threads, but your code shouldn't depend on it to close the pending calls of a run's thread.

For error handling, note that a child already idle with `end_turn` accepts the event without effect, while a terminated thread is the case that makes the request fail.